The `write:plugins` scope on an Admin API key is the credential that the Update Plugin endpoint accepts. With such a key, a caller can send `POST /v1/organizations/plugins/{plugin_id}` to change which stored version of an organization-owned Plugin is served to members, which also pins that version with no current way to undo it. The endpoint belongs to the Plugins API, which Claude Enterprise organizations can use but Claude Platform (Claude Console) organizations and organizations with HIPAA readiness enabled cannot.